After upgrading a verification tool, an engineer at a ferry-scheduling company finds that an old signed file from his archive is rejected with exit status `1`. The file is a checkpoint, a signed commitment to the Access Transparency transparency log (beta), and Anthropic has since rotated out the key that signed it.

The archive is still usable. Earlier keys remain listed in the verifier key set after a planned rotation, so archived checkpoints keep verifying. The flag is what changes: `axt-verify`, Anthropic's open-source verifier, checks a `--from` file's signature against the ECDSA key built into the installed release. A checkpoint signed by a retired key goes in through `--from-trusted`:

```bash
axt-verify --org <organization UUID> --state org.state --from-trusted old.checkpoint run
```

A file whose origin belongs to another organization fails under either flag.